Halfway through a university lecture on Zoom, the live transcript that Kwame maintains for the history department stops updating. The network dropped for a moment, and he needs to decide how the service should recover and when it should give up.

The partner-built Zoom plugin in Anthropic's anthropics/knowledge-work-plugins repository handles this in the last step of its RTMS (Real-Time Media Streams) bot guide, connection monitoring. The bot detects the WebSocket close and retries with exponential backoff, meaning that each wait doubles the one before. Two settings control it:

```javascript
const rtmsConfig = {
    reconnect_max_attempts: 3,
    reconnect_base_delay_ms: 2000
};
```

With the default base delay of 2 seconds, the waits run 2s, 4s, 8s and so on. The bot stops after the maximum number of reconnection attempts, which defaults to 3. These settings apply to mid-stream network failures and are separate from the ones for the initial connection.